**Q: Failed deployment runs only, Managed Agents. Server-side filter?**

Yes: `has_error=true`. The optional boolean `has_error` on `GET /v1/deployment_runs` (Claude API, Managed Agents beta) has three modes. Set to true, it returns runs whose `error` field is non-null, meaning session creation failed. Set to false, it returns runs whose `session_id` is non-null, meaning a session was created. Omitted, it returns both kinds.

```bash
curl "https://api.anthropic.com/v1/deployment_runs?has_error=true" \
    -H 'anthropic-version: 2026-10-21' \
    -H 'anthropic-beta: managed-agents-2026-04-01' \
    -H "Authorization: Bearer $ANTHROPIC_API_KEY"
```

Every run has exactly one of `session_id` or `error` populated, so the true and false results split the runs into two groups with no overlap.